**Q: How do I let a few Kubernetes runners hit the Anthropic API directly again while the Agent Proxy egress policy stays on?**

For Claude Code self-hosted runners behind the self-hosted Agent Proxy (public beta), apply a copy of the `ipBlock` form of the egress policy with a new name, selector, range and egress port:

```yaml
apiVersion: networking.k8s.io/v1
kind: NetworkPolicy
metadata:
  name: claude-runner-direct-api
  namespace: claude-runners
spec:
  podSelector:
    matchLabels:
      direct-api: "true"
  policyTypes: [Ingress, Egress]
  ingress:
    - from:
        - namespaceSelector:
            matchLabels:
              kubernetes.io/metadata.name: <monitoring-namespace>
      ports:
        - port: 8080
          protocol: TCP
  egress:
    - to:
        - ipBlock:
            cidr: <api-range>
      ports:
        - port: 443
          protocol: TCP
```

Set `<api-range>` to the Anthropic API's IPv4 inbound range, and keep `direct-api: "true"` as the only `matchLabels` entry in `podSelector`. Give that label and an `api.anthropic.com` entry in `hostAliases` only to the runners you start that need it, and keep their `egress: agent-proxy` label. While this access is open, sessions can reach the Anthropic API directly too.